**My escalations keep sliding down the queue. I usually write something like "this is affecting customers." Is the lack of numbers hurting me?**

It probably is, going by the customer-escalation skill in Anthropic's customer-support plugin. The first of its best practices reads "Always quantify impact — vague escalations get deprioritized." The skill offers dimensions to put figures on, including breadth (how many customers or users are affected, and whether that count is growing), duration (how long the problem has lasted) and revenue (what ARR is at risk). One of its sample issue descriptions shows the style: "Data export is missing rows — 3 customers reported this week."